**Three sizes of block in `quote-build`: a comparison**

In the claude-for-manufacturing plugin, `quote-build` reads an intake form produced by `customer-inquiry-intake`. The intake form contract lists what `quote-build` does when something on that form is absent or has been ruled out. Some situations block work outright; others "degrade", meaning the quote can continue with a stated caveat. The blocks come in three sizes.

| Scope | Trigger | Reason or handling |
|---|---|---|
| Whole inquiry | `bid_decision_state` is `declined` | The estimator declined it; reopening is a new decision, not a quote |
| Whole inquiry | `inquiry_state` is `superseded` | A later revision exists, and that revision is quoted instead |
| Whole inquiry | `field_sources` is absent | With no provenance, the estimator cannot verify anything |
| One line | No quantity, or `material` is null | Other lines are quoted; the blocked line is listed with the reason |
| One line | `line_bid_decision` is `declined` | Other lines are quoted; this one is listed as not quoted, by the estimator's decision |
| One spec | A `specs` entry lacks `source_ref` | An unsourced tolerance is an inference, not a requirement |

The inquiry-level blocks halt everything on the form. A line-level block removes one part and leaves the rest of the quote in motion. The spec-level block is narrower still and applies to a single characteristic.

A closely related gap is treated more gently. Each `specs` entry also has a `reading_basis`, which in the contract's worked example takes values such as `printed_callout` and `general_note`. If `reading_basis` is missing, `quote-build` does not block the entry. It regards the tolerance as unverified and puts it in front of the estimator at Gate 3, the checkpoint where the design, tolerance reading and operation list are confirmed.